**I picked my workspace on the Data retention page of the Claude Console, but there's no Encryption key option to attach my Azure key. Our org is on the old zero data retention arrangement. Related?**

It is. In a Claude Platform organization with legacy zero data retention (Legacy ZDR), the **Encryption key** setting shows up only after you select **Standard data retention** for the workspace. A customer-managed encryption key (CMEK) needs a workspace that retains data.

Select the workspace, choose **Standard data retention**, then pick your Azure Key Vault key under **Encryption key** and click **Save**. After saving, click **Accept** on the data retention terms. Keep in mind that once attached, the key can't be removed from the workspace or replaced.